Component View and Client View are the two web modes of the Zoom Meeting SDK described in the Zoom plugin's Embed Meetings guide. Component View supplies extractable, customizable UI elements and embeds the meeting in a specific DOM element, which lets the developer build their own interface around it. Client View opens the meeting as a full-page experience using the traditional Zoom UI.